**The feed cannot show who looked or who was turned away**

Someone searching the Activity Feed for evidence that a script listed a Claude Tag Bundle's plugins will find nothing, and a search for an attempt that was refused before storage also comes up empty. The feed records changes to Claude Tag. Two kinds of call to the beta Claude Tag API, which is limited to Claude Enterprise organizations, fall outside it for that reason: `GET` requests, and requests refused before anything is stored.